Before a budget review, Devika, a strategy analyst at a grocery group, is told to find out whether other companies are really putting more money into AI. Her manager wants numbers and wants to know who produced them.

Two figures appear in the foreword of Anthropic's "The enterprise AI transformation guide for retail," and the guide attributes both to PwC. According to PwC, 88% of executives planned to increase AI investment in their teams that year, and 53% of industries were increasing AI usage year-over-year. The two percentages count different things: the first counts executives and their spending intentions, and the second counts industries and their growth in usage. On her slide Devika should credit PwC as cited by Anthropic, and describe the 88% as a plan for that year, not as money already spent.